Picture an administrator who finds data sharing enabled for one Claude model in a single Google Cloud project. That fact, or data retention being on for any Claude model in the company's projects, is the first thing to tell Anthropic. The conversation takes place with the Anthropic account team, or with the Anthropic sales team when no account team exists. Its purpose is to obtain access and the setup guide for Enterprise Frontier Safeguards (EFS), which is in beta on Google Cloud's Agent Platform.